The Claude Code ROI guide in Anthropic's claude-code-monitoring-guide repository estimates ROI per developer with pseudocode that treats `user.account_uuid` as the developer ID. It sums four telemetry metrics per developer (cost, pull requests, commits and added lines) and then derives average cost per commit and average cost per line.

```
// Calculate cost-to-value ratio
developerId = user.account_uuid
totalCost = sum(claude_code.cost.usage) by (developerId)
prCount = sum(claude_code.pull_request.count) by (developerId)
commitCount = sum(claude_code.commit.count) by (developerId)
linesAdded = sum(claude_code.lines_of_code.count{type="added"}) by (developerId)
avgCostPerCommit = totalCost / commitCount
avgCostPerLine = totalCost / linesAdded
```